**Q: I'm computing "percent of all chats that include a source link" for our Claude support agent and comparing it with 80 percent. Right denominator?**

Not quite. The 80 percent target belongs to a metric called citation provision relevance, and its denominator is narrower than all chats. The goal is for Claude to provide relevant sources in 80 percent of the interactions where additional information could be beneficial. Conversations in which a source would add nothing for the customer fall outside that count.

The numerator needs care too. The metric tracks both the frequency and the relevance of the links or sources offered, so a link counts toward the target only when it is relevant. In car insurance support, a customer asking about unique electric vehicle insurance needs is a typical case where an accurate answer with links to sources helps.